For an early screen of a proposed trademark that stops short of a legal opinion, Anthropic's anthropics/claude-for-legal repository on GitHub offers a skill that lists flags and declines to call any mark clear. The screen combines a knockout check for defects in the mark itself with a look at similar marks. That skill is named `clearance`, and it ships in `ip-legal`, the IP Counsel plugin, where it is positioned as a first pass only.